**How can I find out what a published artifact is allowed to do at runtime on my account? I'm working in Claude Code.**

Run `/artifact-capabilities`. It is a bundled skill, meaning a prompt that ships with Claude Code and is handed to Claude, and it loads the reference for the runtime capabilities that a published artifact can use. Examples include calling your connectors and offering a file download. The reference also covers which of those capabilities your account has.

You may not see the command every time. Claude Code offers `/artifact-capabilities` only in some sessions that have artifacts, so having artifacts doesn't guarantee that it appears in your `/` menu.